**Self-hosted Microsoft 365 servers named Microsoft 365 or `m365`**

A self-hosted Microsoft 365 server was treated according to its name from Claude Desktop v20.12914.0 (2026-12-31), in third-party (3P) deployments. If its `managedMcpServers` entry was named Microsoft 365 or `m365`, also with `-`, `_`, or other capitals, Claude read mail, calendars, Teams chats, and files in chats and tasks without asking. To have Claude ask, the administrator set those tools to `ask` in `toolPolicy`.